# How to get signed in to sites in the Claude Cowork built-in browser

The built-in browser is the browser inside the Claude Desktop app that Claude uses for website tasks in Claude Cowork. It is rolling out gradually on Pro, Max and Team plans, and on Enterprise plans where an owner has enabled it. It is separate from your own browser, so your saved logins stay invisible to Claude unless you choose to import them. You have two ways to give Claude access to an account.

**Import existing logins**

1. Check that your setup supports import. On macOS you can import from Chrome, Edge or Firefox. On Windows and Linux (beta), import works from Firefox. Safari import isn't available.
2. The first time the built-in browser opens, look for the option "Stay signed in to your sites by importing cookies from your browser."
3. Click "Import cookies" to bring saved logins over in one step.
4. Choose the sites you want, since import works site by site. Banking, email and single sign-on sites stay unchecked by default.

**Sign in as you go**

You can also log in to a site inside the built-in browser when a task needs it. Claude remembers your logins across Cowork sessions, so you don't have to sign in again.

**Before you add an account**

Anything you sign in to inside the built-in browser is available to Claude in future Cowork sessions on that computer. Be deliberate about which sites you add, especially those that handle money or personal information. Anthropic strongly advises against using the built-in browser, or the Claude in Chrome extension, to manage or take actions involving sensitive information such as financial accounts, medical information or other people's personal data.